For one wedding in a Ruby event-planning assistant, every turn costs two requests: a small one that comes back "not found" and a large one with the whole history. Other weddings behave normally. The developer wants the wasted attempt to stop.

The assistant uses the SDK thread helper for message threads (beta, header `message-threads-2026-08-12`). When a continue request returns `thread_not_found`, the helper replays the full conversation in a new create request. If the first continue request after that replay returns `thread_not_found` again, the API might be unable to store that conversation. By default, the helper then replays on every turn.

Creating the helper with `unsupported_request_behavior` set to `:continue_unthreaded` (`continue_unthreaded` in Python) changes this. The helper stops using `thread` when that second `thread_not_found` arrives. The same setting makes it carry on without `thread` after a `thread_unsupported_request` error.